**Q: Which people-related Admin API endpoints are shared between Claude Console and Claude Enterprise, and which aren't?**

Members and invites are shared. Claude Console (Claude Platform) and Claude Enterprise (claude.ai) organizations call the same endpoints for them, under `/v1/organizations/users` and `/v1/organizations/invites`, each with its own kind of Admin API key.

Groups and custom roles are not shared. Their endpoints, under `/v1/organizations/rbac_groups` and `/v1/organizations/rbac_roles`, exist only for Claude Enterprise and are not available to a Claude Console organization.

Within Claude Enterprise the two also differ in what you can do. Groups can be read, created, renamed and deleted through the API. Custom roles are read-only: you can fetch them and the permissions they grant, but you cannot change them with an API call.